Sam publishes a Claude Code plugin and is writing a test fixture for a script that reacts when users type one of its skills. He isn't sure whether the name arrives with the plugin prefix, or whether the arguments arrive as a list.

The script runs on the `UserPromptExpansion` hook event, which fires as a typed command expands into a prompt. For `/my-plugin:example-skill arg1 arg2`, the input looks like this:

```json
{
  "session_id": "abc123",
  "transcript_path": "/Users/.../00893aaf.jsonl",
  "cwd": "/Users/...",
  "permission_mode": "default",
  "hook_event_name": "UserPromptExpansion",
  "expansion_type": "slash_command",
  "command_name": "my-plugin:example-skill",
  "command_args": "arg1 arg2",
  "command_source": "plugin",
  "prompt": "/my-plugin:example-skill arg1 arg2"
}
```

Here `command_name` keeps the plugin prefix and has no leading slash, `command_args` is one string, `command_source` is `plugin`, and `prompt` holds the full line as typed.